A startup sells a tool that converts old database scripts to a new framework, with Claude writing the code autonomously. After the upgrade to Claude Fable 5.2 at its most thorough setting, some jobs cost more, although the per-token price fell. The traces show helper agents rechecking finished work.

These helpers are subagents. In an agentic coding product at higher effort levels, such as `xhigh` and `max`, Anthropic observed Claude Fable 5.2 starting subagents to review its own work. On the same tasks, Claude Fable 5.1 didn't. Subagents can account for a large part of what a session costs, so a price estimate taken from Claude Fable 5.1 runs may not hold.

The team should repeat its effort sweep, comparing effort levels on its own evals, record new cost and latency baselines for `claude-fable-5-2`, and set expectations for subagent use in its prompts.